Which call reveals that kept reasoning broke? Picture an application on Claude Fable 5.1 that gets a summary from the Claude API, places it ahead of a few recent turns and continues. The summary arriving successfully is no evidence about the thinking blocks in those recent turns. Their validity first shows on the next request, the one that sends the summary block followed by the kept turns. A test therefore inspects that request and not the response from compaction (beta header `compact-2026-09-04`).